**Q: Our bootstrap response sets `desktopHome` to `off`. Will Claude Desktop still download Claude's virtual machine at startup, before it has reached our server?**

Not on Claude Desktop 19.28495.1 or later, once the device has applied such a response. When the response from your bootstrap server (the HTTPS endpoint that returns per-user configuration) leaves Claude's virtual machine unused, as `desktopHome` set to `off` does, the device saves a mark in the small record that it keeps between launches.

At the next launch, the app sees that mark and neither downloads nor starts the virtual machine until it applies a response from your server. The mark belongs to the record that signing out of Claude Desktop deletes, so it doesn't survive a sign-out.